**Q: People leave our Mac app open all day. Should I add a timer that renews the App Attest credential for Claude before it lapses?**

Skip the timer. An App Attest access token for the Claude API expires after 1 hour, and the Claude for Foundation Models Swift package requests new tokens by itself as they expire.

The package also handles the first use of Claude on each device. The app asks Anthropic for a challenge, attests the device with Apple's `DCAppAttestService`, and trades the verified attestation for an access token. All of that runs automatically, so your app contains no attestation code of its own. Note that the package is in beta: it requires the OS 27 betas, and its APIs might change.